A corporate trainer asks that shared slides appear in the training app when a presenter starts, follow a switch to another presenter, and disappear when nobody is sharing. The app's developer looks for the place to put that logic.

In Custom UI mode of the Zoom Windows Meeting SDK, it belongs in a method of `ICustomizedShareRenderEvent` that fires when the share source changes or sharing closes:

```cpp
void onSharingSourceNotification(unsigned int nShareSourceID) override;
```

The partner-built Zoom plugin's Virtual Method Implementation Guide (anthropics/knowledge-work-plugins, SDK v6.7.2.26830) gives two cases. When the callback arrives with a new ID, the app should call `SetShareSourceID(nShareSourceID)` and `Show()`. When sharing stops, `nShareSourceID` is 0, and the app should call `Hide()`.

The developer's handler therefore tests the ID first. A value of 0 leads to `Hide()`, and a new ID leads to the other two calls.